Dmitri, a DevOps engineer, is building a scheduled job that looks up an organization invitation. He has the API key stored in an environment variable but has not decided how the request should present it.

The Claude API reference example for Get Invite, the beta organization endpoint `GET /v1/organizations/invites/{invite_id}`, passes the API key as a bearer token. A bearer token is a credential written after the word `Bearer` in the `Authorization` header, and here the credential is the key itself:

```bash
curl https://api.anthropic.com/v1/organizations/invites/$INVITE_ID \
    -H 'anthropic-version: 2026-10-21' \
    -H "Authorization: Bearer $ANTHROPIC_API_KEY"
```

Dmitri's job should set `Authorization: Bearer $ANTHROPIC_API_KEY`. The example wraps that header in double quotes, which lets the shell substitute the variable's value.